`mue`, `mue_medicaid`, `ptp` and `ptp_medicaid` are reference tables in the anthropics/healthcare fraud-detection skill, all built from quarterly CMS zip files. The two `mue` tables hold NCCI Medically Unlikely Edits (MUE) and feed detectors D1 and D11. The two `ptp` tables hold NCCI Procedure-to-Procedure (PTP) edits and feed D2. The PTP download is split into files f1 through f4, and the `v###` version in its name must be re-probed every quarter:

```
cms.gov/files/zip/medicare-ncci-{q}-practitioner-ptp-edits-ccipra-v###r0-f{1-4}.zip
```